To make one of its models more accessible for a wide range of use cases, Anthropic set new rates on December 3, 2024: $0.80 per million input tokens and $4 per million output tokens. Customers paid these rates whether they used the Anthropic API, Amazon Bedrock or Google Cloud's Vertex AI. The model was Claude 3.5 Haiku. Its latency-optimized variant on AWS Trainium2 chips was priced separately, at $1 for input and $5 for output per million tokens.